**Where dictation in Claude for M365 is transcribed**

Dictation in Claude for M365 performs no transcription on the user's device. Once the user starts dictating, the add-in streams the audio to Anthropic's transcription service, which is the same infrastructure that powers dictation in the Claude apps. The transcribed text then displays in the composer, where the prompt is written. Dictation is available in desktop Excel, PowerPoint, Word, and Outlook under direct Claude authentication.